**Passwords and API keys in Claude Desktop exports**

A Claude Desktop export can contain passwords or API keys if they are present in the exported items. Those items cover attached files, projects with their files, memory, scheduled tasks, saved skills, uploaded plugins, some app preferences and local MCP (Model Context Protocol) servers. Two things stay out of it: sign-ins and the local servers' variable values. This wider export came with v4.23118.0 on 2026-11-05 and applies under the managed key `claudeAiImport` with `exportEnabled`.